**Q: Why the fuss about `127.0.0.1`? I normally port-forward without flags and hit `localhost`. I'm testing a fresh self-hosted Claude Managed Agents server on Kubernetes.**

You send keys to that port, so you need to know which program is listening. With `--address 127.0.0.1`, the forward fails if another program already holds the port:

```bash
kubectl -n cma-server port-forward --address 127.0.0.1 svc/cma-server 8400:8400
```

When it fails that way, free the port and rerun the command before going further, because the other program could read the keys you send. In a second terminal, point the `ant` CLI at the numeric address, not `localhost`:

```bash
export ANTHROPIC_BASE_URL=http://127.0.0.1:8400
```

These names belong to a new install. A server values file with `earlierNames: true` uses different ones.